**The platform we deploy Claude on doesn't take `inline-tools-2026-09-15`. Am I stuck with whatever tools existed on the first request?**

You can still add one, in two steps. First, append the new tool to the end of `tools` with `defer_loading: true`. That addition isn't a change for the prefix check, the test that compares what came before a thinking block on models with preserved thinking. Second, offer the tool by name in a system message:

```json
{
  "role": "system",
  "content": [
    {
      "type": "tool_addition",
      "tool": { "type": "tool_reference", "name": "get_weather" }
    }
  ]
}
```

This route uses the beta header `mid-conversation-tool-changes-2026-07-01`. Once a message refers to the tool, updating or removing its entry in `tools` does count as a change.